**Q: Our extraction eval on the cheapest Claude model came in under target. I assume the fix is to move up to Sonnet or Opus?**

Not yet. Claude Academy's Introduction to Evals course advises reading the failures and fixing the prompt first whenever a model lands below your accuracy floor, meaning the minimum eval score you require before using a model. A bigger model raises the price of every request you send after the switch. A prompt change takes a few minutes, and you can test it right away.

In the course's August 2026 demo, Claude Haiku 4.5 scored 84% against a 90% floor, while Claude Sonnet 5 and Claude Opus 5 got all 50 cases right. A prompt fix brought Haiku 4.5 to 100%. Results will differ on newer models.